Solve Intelligence's chat assistant is where Claude builds a patent application together with the attorney. As Anthropic's case study describes it, the work starts from whatever the attorney already has, such as interview notes or a recording of a client call, and Claude takes in that material whole. It uses specialized tools for figures, chemical structures and sequence listings, so attorneys do not have to reformat what they hold.